**Q: We switched a big workload to Claude fast mode this morning and got 429s, though we're well below our limit. Surely a 429 means the rate limit was exceeded?**

Not always. Besides its dedicated rate limit, fast mode (the Claude Platform option for higher output tokens per second) has ramp limits of its own, which come into play when usage climbs sharply. After a steep jump in fast mode traffic, requests can come back with a `429` error even though your organization hasn't reached its fast mode rate limit.

Moving a large workload over all at once is the kind of sharp increase that can trigger this. So when the `anthropic-fast-input-tokens-remaining` and `anthropic-fast-output-tokens-remaining` response headers show room to spare, look at how abruptly your fast mode usage rose.